A build engineer is evaluating a sample React project from a terminal. He wants to run its component checks without clicking through a browser dashboard, and he wants to check the types as well.

The `phase-3-verify` project in Anthropic's How We Claude Code workshop (anthropics/cwc-workshops repository) has a command for each job. After entering the folder and installing, he runs:

```sh
cd phase-3-verify
bun install
bun run verify       # run the verification matrix headlessly
bun run typecheck
```

`bun run verify` runs the verification matrix headlessly, that is, without a visible interface. `bun run typecheck` runs the type check. The project is a Vite + React todo app in which every unit declares fixtures, invariants, and a machine-readable DOM contract. If he later wants the dashboard, `bun run dev` serves it at `/verify` on http://localhost:5199.